**Q: How do I edit an existing memory in a Managed Agents memory store when I'm calling Claude through Amazon Bedrock?**

Send a `POST` request to the Update a Memory endpoint, part of the beta Managed Agents memory store API on Amazon Bedrock. A memory is a text document stored at a path inside a memory store. The host is `https://bedrock.$AWS_REGION.amazonaws.com`, and the route is:

```
POST /anthropic/v1/memory_stores/{memory_store_id}/memories/{memory_id}
```

This one endpoint covers two kinds of edit. Put `content` in the JSON body to change the memory's text, put `path` in the body to rename it, or send both fields to do both in a single call. For example, this body rewrites and renames a memory:

```json
{"content": "Deploys happen on Tuesdays.", "path": "/team/deploys.md"}
```